Contact your Anthropic account team for two changes to user profile links that the Verification Portal won't make. A link ties an AWS account on Amazon Bedrock, or a project on Claude Models on Google Cloud (Google managed), to the organization that creates your user profiles for attributing Claude requests to end customers. One change is moving an account or project that is already linked over to a different organization. The other is linking more accounts or projects than the portal's limit permits.